On a regional news desk, a reporter is assigned a winter series that has to cover flu season, overdose trends and school-age shots, and he wonders whether one tool can handle subjects that far apart. The PopHIVE plugin for Claude covers all three. It answers questions in four areas. Respiratory disease activity includes RSV, flu, COVID and measles. Chronic disease prevalence includes diabetes and obesity. Injury trends include overdose, firearm injuries and heat illness. The fourth area is childhood vaccination coverage. PopHIVE handles these questions across US states and counties, so the reporter can ask about flu activity in his state for one story and about vaccination coverage in a nearby county for the next.